Claude's background memory review runs from time to time on Pro, Max, and Ultra plans and tidies the notes Claude has saved from a user's chats. During a review, Claude links related notes, merges duplicates, and moves outdated lines under a History heading in the same note. It doesn't add new facts. The review stops when the user pauses or resets memory.